**Rejected, with no hint about what is missing**

A client developer writes to Ravi, who runs a C# document-search server: the user is signed in, the server refuses the call, and nothing in the response says which permission to ask for. Ravi has been answering such messages by hand.

The Model Context Protocol (MCP) C# SDK sends no `403` challenge when a valid token lacks a required scope, the permission name the server demands. An `OnForbidden` handler in ASP.NET Core's `AddJwtBearer` supplies the missing `WWW-Authenticate` header:

```csharp
options.Events = new JwtBearerEvents
{
    OnForbidden = context =>
    {
        context.Response.Headers.WWWAuthenticate =
            $"Bearer error=\"insufficient_scope\", scope=\"mcp:tools\", resource_metadata=\"{resourceMetadataUrl}\"";
        return Task.CompletedTask;
    },
};
```

`resourceMetadataUrl` is the address of the server's Protected Resource Metadata (PRM) document, such as `http://localhost:3000/.well-known/oauth-protected-resource/mcp`. Clients now read `insufficient_scope` and `mcp:tools` from the header and know which scope they need.